**Creating a new project in riv2025-long-horizon-coding-agent-demo**

The CLAUDE.md of Anthropic's `riv2025-long-horizon-coding-agent-demo` repository, built for the AWS re:Invent 2025 demo and now archived and no longer maintained, lists four steps for adding a project:

1. Create `prompts/{project-name}/BUILD_PLAN.md` with the full specification.
2. Optionally add `EXAMPLE_TEST.txt`, `DEBUGGING_GUIDE.md` and `system_prompt.txt`.
3. Rebuild and push the Docker image, since prompts are baked into it.
4. Launch the agent:

```bash
make launch PROJECT_NAME={project-name}
```

Only the build plan is required among the project's prompt files.